**First week on Kubernetes here! My Managed Agent session can't reach the server behind our MCP tunnel, which a teammate installed with Anthropic's Helm chart. Where do I even look?**

Start with the pod logs. The chart installs the tunnel stack as a single Deployment, and two containers in it have logs worth reading: `mcp-proxy`, which is the proxy, and `cloudflared`, which connects out to the tunnel edge. The `-c` flag picks the container, so run the command once for each:

```bash
kubectl -n mcp-tunnel logs deploy/mcp-tunnel -c mcp-proxy
kubectl -n mcp-tunnel logs deploy/mcp-tunnel -c cloudflared
```

These commands match an install named `mcp-tunnel` in the `mcp-tunnel` namespace. Check both containers whenever end-to-end verification fails, whether the test came from a Managed Agent session or a Messages API request. MCP tunnels on Claude Platform are a research preview feature.